# Troubleshooting: When Claude Lacks the Context You Expected

Each entry below covers a condition to check when Claude, Anthropic's AI assistant, does not seem to have the material you want it to use.

**A conversation from my laptop is missing on my phone.**
Check that you are signed in. Conversations, projects, memory and preferences sync across all devices on that condition. The web, desktop and mobile apps themselves are available on Free, Pro, Max, Ultra, Team and Enterprise plans.

**I expected a 1M-token context window.**
The context window is how much material Claude can take in during a single conversation. It holds 200K+ tokens, roughly 500 pages of text or more. Going up to 1M tokens has two requirements: a Pro, Max, Ultra, Team or Enterprise plan, and a supported model. Check both.

**Claude is not drawing on my Slack workspace.**
Claude searches a workspace's channels, direct messages and shared files when Slack is connected to Claude, so confirm that the connection is in place. To talk to Claude from within Slack, use Claude Tag: open the AI assistant header from any channel or conversation, or tag Claude in a thread.

**I want Claude to review my schedule.**
Connect your calendar to Claude through a connector, the feature that links your tools to Claude. After that, you can ask Claude to look at the calendar and pick out tasks that it could support, for example: "Look at my calendar for this week and list the tasks you could help me with."